**Self-check quiz: operating Agent Skills with the Claude API**

Agent Skills are directories of instructions, anchored by `SKILL.md`, that direct Claude on specific workflows. Choose an answer, then read the explanation.

**1. What is the most Skills that one Claude API request can include?** (a) 5 (b) 20 (c) no limit

*b.* The maximum is 20 per request. For a role that needs more, consider folding narrow Skills into broader ones or routing requests to different Skill sets by task type.

**2. When may three narrow Skills be merged into one?** (a) when their owners agree (b) when the merged Skill's evaluations confirm equivalent performance

*b.* A Skill such as `sales-operations` has to match the individual Skills that it replaces.

**3. How do you learn which Skills went into past requests?** (a) usage analytics from the Skills API (b) logging in your application

*b.* The Skills API does not currently provide usage analytics. Monitoring also involves tracking usage patterns, gathering user feedback, and periodically rerunning evaluations to spot drift or regressions.

**4. A Skill's output quality is consistently low. What is the response?** (a) deprecate it (b) rewrite its instructions or add validation steps

*b.* Deprecation is the response to failures that persist across updates.

**5. A Skill passed on Opus, and your organization also uses Haiku and Sonnet. Is testing complete?** (a) yes (b) no

*b.* Skill effectiveness differs from model to model, so testing should cover the models that the organization uses.